**Q: A teammate hardcoded one cache-read discount in our cost calculator ages ago. We now call more than one Claude model. Can the constant stay?**

It should go. On the Claude API, tokens read from the prompt cache are billed at a fraction of the base input rate, and that fraction differs by model. A single constant therefore can't be trusted across all the models you call.

Look up the cache-read value for each model on the pricing page and have the calculator apply the one matching the model that served the request. Keep cache reads as a separate count from regular input, cache writes, and output, since all four are priced at their own rates.